**I saved my auto-connect declaration in the Claude developer portal. Is the listing marked right away, or does someone look at it first?**

Saving doesn't guarantee immediate marking. Anthropic may review any declaration of Enterprise Managed Auth support (auto-connect, available on Claude Team and Enterprise plans) before it marks the connector's listing. Review is certain in one case: when your server's metadata doesn't list the ID-JAG grant profile. ID-JAG stands for Identity Assertion JWT Authorization Grant, the specification on which the identity assertion is based. If your metadata does list the profile, a review is still possible. In either case, the listing must be Verified, because Anthropic marks only Verified listings as supporting Enterprise Managed Auth.